**IAM actions for signing in, adding a key, and viewing keys for CMEK on Claude Platform on AWS?**

The IAM principal you sign in with needs four actions for those three tasks, all in the `aws-external-anthropic` namespace:

| Task | Action |
| --- | --- |
| Sign in | `aws-external-anthropic:AssumeConsole` |
| Add a key | `aws-external-anthropic:RegisterKey` |
| View keys | `aws-external-anthropic:ListKeys` and `aws-external-anthropic:GetKey` |

Viewing takes both `ListKeys` and `GetKey`. These grants cover getting into the Claude Console, registering your AWS KMS key for customer-managed encryption keys (CMEK), and seeing the keys. Attaching a key to a workspace is a separate task with its own permissions, which these four actions don't include.